Researchers who still wanted to work with Claude Sonnet 4 or Claude Opus 4 had an option after Anthropic announced on June 15, 2026 that both models were retired and that Claude API requests to them return an error. Anthropic said they could ask for continued access, and the channel it named for making that request was the External Researcher Access Program.